**Twelve models covered by refusals and fallback troubleshooting**

Claude's refusals and fallback troubleshooting guidance, which addresses declined requests and retries on other models, names twelve supported models:

- Fable: `claude-fable-5-2`, `claude-fable-5-1`, `claude-fable-5`
- Mythos: `claude-mythos-5-2`, `claude-mythos-5-1`, `claude-mythos-5`
- Opus: `claude-opus-5-6`, `claude-opus-5-5`, `claude-opus-5`
- Sonnet: `claude-sonnet-5-6`, `claude-sonnet-5-5`
- Haiku: `claude-haiku-5-5`